**What `readFile()` can read (TypeScript Agent SDK)**

`readFile()` in the TypeScript Agent SDK serves a narrower set of files than Claude Code's Read tool. It can read a regular file inside one of the session's working directories, such as `cwd` and `additionalDirectories`, and a few of Claude Code's own files for the session, such as tool results. For anything else, the call resolves with `null`. `Read` deny and ask rules still block a matching path, while a broad `Read` allow rule doesn't open the rest of the filesystem to `readFile()`.